**Example: `CLAUDE_CONFIG_DIR` with `CLAUDE_CODE_PROJECT_DIR_NAME`**

`CLAUDE_CONFIG_DIR` and `CLAUDE_CODE_PROJECT_DIR_NAME` together decide where Claude Code (v2.1.234 or later) stores a session's transcripts and auto memory. Consider this launch command:

```bash
CLAUDE_CONFIG_DIR=/srv/tenant-a CLAUDE_CODE_PROJECT_DIR_NAME=work claude
```

The session's transcripts and auto memory go under `/srv/tenant-a/projects/work/`. The name `work` takes the place of the one Claude Code would otherwise derive from the working directory path. With `CLAUDE_CONFIG_DIR` unset, Claude Code would ignore `CLAUDE_CODE_PROJECT_DIR_NAME`.